**Q: I assumed the Claude compliance feed only logs Google Drive integrations being enabled or disabled. Are changes to an existing one invisible?**

They aren't. Besides the enable and disable events, the Claude Compliance API has a third activity type, `claude_gdrive_integration_updated`, which means a Google Drive integration's configuration was updated. You receive it from `GET /v1/compliance/activities` like any other activity. Its `integration_id` is required, so every update can be tied to a specific integration. Its `folder_id` is optional and nullable, so treat it as possibly absent or null. To follow an integration through its whole life, request `claude_gdrive_integration_created`, `claude_gdrive_integration_updated` and `claude_gdrive_integration_deleted` together through the `activity_types[]` query parameter and match the results on `integration_id`.